Streaming in the Messages API lets an application display which tool Claude chose as soon as the tool's name arrives. For an app that uses tools, where Claude calls a developer-defined tool and the developer's code runs it, this gives the interface something specific to show early. The Claude Academy course "Tool use with the Messages API" covers this use of streaming for developers whose tool use already works.